Organization linking, done at https://portal.anthropic.com/linked-accounts, lets a company accept the terms for end-customer zero data retention (ZDR) once instead of in each organization it offers ZDR from. A company can't undo a link itself, so one whose organizations aren't yet linked in Anthropic's Verification Portal should first decide whether to keep them separate. Keeping them separate means accepting the terms in each one. Otherwise, the order is to check for reasons to wait, link the organizations, and accept once.